Signing in works, but no models show up to choose from: a Claude for Government user who sees this in Claude Desktop should ask the organization's owner to check their access. The list in question contains the models the organization has given that user, and the control that displays it is the model picker.